**Q: New to this: my client lost its connection for a few minutes. Where do I look to find the tool calls that nobody has answered?**

Look in the full history of every thread. For a Claude Managed Agents session with async tools (beta, header `managed-agents-2026-04-01`), list the session's threads, and then list each thread's events from the start.

Two shortcuts can miss calls. Checking only the latest idle event fails because a call can wait on your client while the thread is `running`, so that event might not list it. Resuming from the last event that you read fails because an event can become readable later than an event that follows it, so an earlier one may have appeared behind your position.